A `code` block holds Claude Code settings in a Claude apps gateway policy, and it has a side effect on Claude Desktop. When the same policy also has a `desktop` key, which opts the policy in to serving Claude Desktop, a `code` block containing settings turns off the WebSearch tool. The tool is turned off in three places in Claude Desktop: Cowork, Chat, and the Code tab.